Sorting a support ticket into a category takes two inputs: the list of allowed categories and the text of the ticket. Anthropic's example prompt passes each one as a template variable inside its own XML tags, categories first:

```
First, let's review the available categories:

<category_list>
{{CATEGORY_LIST}}
</category_list>

Now, here is the content of the support ticket you need to classify:

<ticket_content>
{{TICKET_CONTENT}}
</ticket_content>
```

The model, cast as an AI assistant specialized in classifying customer support tickets, picks the best-fitting category and gives its reasoning. This is the ticket-classification sample prompt on Anthropic's customer support solutions page.